An identifier in the Claude API that starts with `uprof_` belongs to a user profile. It arrives in the `id` field of the response after a platform registers a customer with `POST /v1/user_profiles`. The same response carries a `created_at` value, the RFC 3339 timestamp of the profile's creation, and a `type` value fixed at `user_profile`. The object holding these fields is called `UserProfile`.